PHP developers building tools for the Claude API supply two things: a closure that runs the tool and a schema for its inputs, authored by hand. The piece that wraps the closure around the schema is `BetaRunnableTool`. The same authoring work falls on anyone who handles tool use manually and on anyone whose SDK lacks tool runner support. In all of these cases the tool is declared in the raw JSON schema format, with `name`, `description` and `input_schema`.